**If I spend 90 minutes on Anthropic's Claude Code Level 1 workshop, what do I walk away with?**

According to Anthropic, attendees of "Claude Code, Level 1: From Ticket to Pull Request" leave with the following:

- A ticket taken from first read to a reviewed pull request with Claude Code
- A CLAUDE.md and a skill they wrote themselves
- A review subagent and a hook that blocks a bad push
- The first thing to run on their own repo right after the session, and a clear path to Level 2

In the workshop, the CLAUDE.md holds the team's standards, and the skill teaches Claude Code the team's pull request format.